Streaming delivers a Claude API response as it is produced, so a person can watch it arrive. As a latency lever, it shortens the wait people feel more than it shortens the total time. It is worth proposing when the code does not yet stream and someone watches the response come in. For a caller nobody watches, streaming is not a relevant latency change.